**Looking up the rate limits for one model**

When you need the limits that govern one particular model, you can have the Claude API return only the entry that includes it. Give either an alias or the full model name. A 404 has two possible causes here: the model has no rate limits for this organization, or it wasn't found. This lookup uses the optional `model` query parameter of List Organization Rate Limits, `GET /v1/organizations/rate_limits`.